So that a reviewer can see where each authority in a cease-and-desist draft came from, every citation carries a tag that is never to be removed:

```
[Westlaw]
[user provided]
[model knowledge — verify]
[web search — verify]
```

A cite that neither the user nor a research tool supplied stays in placeholder form, for example `[CITE: Lanham Act §32, 15 U.S.C. §1114]`. Depending on the matter, the legal basis may rest on Lanham Act §32, §43(a), 17 U.S.C. §501, state UCL or a contract section. Claude receives these instructions from the `cease-desist` skill in the ip-legal plugin of Anthropic's claude-for-legal repository.